**Scripted or CI setup of Claude Code on Google Cloud**

CI jobs and scripted rollouts can connect Claude Code to the Google managed Claude service and skip the login wizard. The shell that launches `claude` carries three exports instead, including the region and your own project ID in place of the placeholder:

```bash
export CLAUDE_CODE_USE_VERTEX=1
export CLOUD_ML_REGION=global
export ANTHROPIC_VERTEX_PROJECT_ID=YOUR-PROJECT-ID
```

Run `/status` to check. A missing API provider line means the process never received `CLAUDE_CODE_USE_VERTEX`, `CLOUD_ML_REGION` and `ANTHROPIC_VERTEX_PROJECT_ID`.